**I saw that fast mode left research preview, so I'm about to strip the beta header from all our Opus requests. We use Opus 5.5, Opus 5 and Opus 4.8. That's safe now, isn't it?**

Only for one of the three. Anthropic ended the fast mode research preview for Claude Opus 5.5, and on that model the `fast-mode-2026-02-01` beta header is no longer needed. In the same announcement, Anthropic said that fast mode is still a research preview on Claude Opus 5 and Claude Opus 4.8, and that you should keep the beta header on requests to those two models.

If your code shares one header setup across all three models, you can leave it as it is, because nothing breaks when a Claude Opus 5.5 request still sends the header.